Editing an instruction file to raise an eval score only makes sense if the score responds to that file. To find out, remove the file from the Claude API application and look for a lower score, then restore it and read the transcripts for signs that it takes effect. The same pair of runs works for a tool or a memory store. Little change in either direction means the eval misses that lever, and it fails the check that the mechanism is wired.